Checking what prompt text a Python application actually sent to Claude is possible through the logs of the Anthropic Python SDK, which can record whole request bodies. That visibility has a cost: the same logs can hold credentials, so they should be treated as private. Request bodies are written at the debug level, which is enabled by setting an environment variable in the shell:

```bash
export ANTHROPIC_LOG=debug
```